Turning diligence findings into a disclosure schedule of material contracts takes two things from the purchase agreement: its definition of "Material Contract", which decides what is listed, and its schedule format, which decides how the list looks. Anthropic's claude-for-legal repository on GitHub has a skill for this work. It is named material-contract-schedule, and it sits in the Corporate Counsel plugin, whose directory is corporate-legal.